The major version number of the `anthropic` gem, the Anthropic Ruby SDK, determines which Claude API version an application's requests use. Every request to the Claude API carries an API version, and the Ruby SDK uses the one that was current on the release of its major version. Upgrading the gem to a new major version is therefore how an application adopts a newer API version. As an example, version 2.0.0 of the gem was the first to use API version `2026-10-21`.